Picsart Media Studio, a video and image plugin in the Claude marketplace, has a listing that names six uses. They are headed Start from a Template, Use Your Own Media, Edit and Assemble Videos, Add Captions, Reframe Videos, and Preview and Export. Each of the six headings is followed by an example prompt written in plain language.